**Q: My token count for an async tools request is higher than what I get by adding up my own messages. What else is Claude's token counting including?**

Three things that are easy to overlook. For a conversation with async tools, the count covers:

1. The wait tool, which Claude calls to wait on async work.
2. The text that the API adds to results.
3. Any call that Claude still receives after a compaction summary.

The second item is text you never wrote, so a tally of your own content misses it. Token counting supports async tools and applies the same rules as a Messages request, so build the request you count the way you would build one for the Claude Messages API.